A developer running a product-manual chatbot for a dishwasher brand turned on prompt caching, which reuses a repeated opening portion of a request, and now wants proof that it is working. The Claude API reports this on every response. In the Python SDK, three fields on `response.usage` split the input tokens by how they were billed:

```python
print(response.usage.cache_creation_input_tokens)
print(response.usage.cache_read_input_tokens)
print(response.usage.input_tokens)
```

`cache_creation_input_tokens` counts tokens written into the cache, which cost about 1.25x. `cache_read_input_tokens` counts tokens served from the cache, at a reduced price that differs by model. `input_tokens` covers the uncached remainder, charged at full cost. Printing all three across a few repeated questions about the manual shows whether the long manual text is being read back from the cache or paid for again.